**Where's the new status in the Enterprise Frontier Safeguards webhook payload? I can't find it.**

There isn't one. On Claude Platform, the `user_profile.program_status_updated` event only identifies the customer:

```json
{
  "type": "event",
  "id": "whe_8c1d3e7a2f9b4d6e0a5c7f1b3d9e2a4c",
  "created_at": "2026-11-20T17:02:41Z",
  "data": {
    "type": "user_profile.program_status_updated",
    "user_profile_id": "uprof_011CZkZCu8hGbp5mYRQgUmz9",
    "id": "uprof_011CZkZCu8hGbp5mYRQgUmz9",
    "organization_id": "org_011CZkZBj9RsYd3wNcHvKq6t"
  }
}
```

The top level holds `type`, the event's `id`, and `created_at`. The event name sits in `data.type`, beside `user_profile_id`, `id`, and `organization_id`. Take `data.user_profile_id`, call `GET /v1/user_profiles/{id}` with it, and read the current Enterprise Frontier Safeguards status from `programs.efs`.